**Trust policy for the role a Claude apps gateway assumes**

The trust policy on the IAM role named in a Bedrock upstream's `assume_role` block (Claude Code v2.1.281 or later) allows `sts:AssumeRole` for the Claude apps gateway's own principal, such as its IRSA or ECS task role. That principal needs `sts:AssumeRole` on the role and no Amazon Bedrock permission of its own. Drop the `Condition` if you set no `external_id`.

```json
{
  "Version": "2012-10-17",
  "Statement": [{
    "Effect": "Allow",
    "Principal": { "AWS": "arn:aws:iam::111111111111:role/claude-gateway" },
    "Action": "sts:AssumeRole",
    "Condition": { "StringEquals": { "sts:ExternalId": "your-external-id" } }
  }]
}
```